Field recorders feed a birdsong survey app, whose agent prints long species lists as it goes. After an error, the session appears busy all afternoon without producing anything.

In Claude Managed Agents (beta) with async tools, the server can pause the agent's scripts when the agent has a lot of unread output, even after a stop other than the budget. Unless a call waits on you, the primary thread then stays `running` until it gets a message or an interrupt. Sending either one is the fix. With neither for a few hours, the server sends a `session.error` event and the thread goes idle with `retries_exhausted`.

Two cases end differently, with the server ending the paused scripts: a subagent's thread, and the primary thread after an `exhausted` error from outside a model request. An `exhausted` error is a `session.error` event whose `retry_status` has that type.